Customer survey comments flow through a pipeline that has Claude Sonnet 5.5 tag each one in JSON. Its parser was tuned to this model's habits, such as comparing enum values case-insensitively. The maintainer set `fallbacks: "default"` and wonders whether a newer model could start answering unannounced.

For a request that carries a structured outputs schema (a JSON schema for the response), it won't. Such a request moves from a Claude 5.5 or earlier model to a later one only when the developer names the later model explicitly. There are two places to do so: the `model` field, or an entry in `fallbacks`, the server-side fallback setting on the Claude API.

Neither a model alias nor `fallbacks: "default"` moves the request to a later model. When the maintainer is ready to upgrade, they put an ID such as `claude-sonnet-5-6` in `model` or in a `fallbacks` entry.